**Questions and answers: daily use of Claude Code 2.1.281**

The answers describe Claude Code 2.1.281, released on September 23, 2026.

**A long tool call is running and I need to send a message immediately. Will I lose the turn?**
Use send now, which is ctrl+enter or ctrl+x ctrl+s. The release changed it to move running tools to the background. Previously it cancelled the turn.

**Where do I turn on fast mode in a cloud session?**
In Claude Code on the web, open the model menu in the composer, the box where you write messages. The release added a Fast mode switch there. It was shown only when your plan included fast mode and the selected model supported it, so a missing switch points to one of those two conditions.

**I answer many permission prompts. How can I tell whether auto mode would help?**
Run `/insights`. It gained a recommendation about auto mode, the mode in which a classifier reviews actions. The recommendation estimated how many of the permission prompts in your recent sessions auto mode could have handled.

**Why does typing @ no longer suggest an MCP Apps UI resource?**
The release made MCP resource lists skip those resources, in @-mention suggestions and in the resource list tool alike. Reading such a resource by URI continued to work.